**Troubleshooting: prompt cache misses in a long Claude Opus 4.8 session**

*Symptom.* A multi-turn conversation on the Claude Messages API with `claude-opus-4-8` misses the prompt cache, so the opening part of the prompt (the prefix) isn't reused from the previous turn.

*Check 1: length.* Claude Opus 4.8 caches prompts of at least 1,024 tokens. That threshold is lower than the one for Claude Opus 4.7, but anything shorter is still not cacheable.

*Check 2: find where the prefix changed.* Cache diagnostics, launched in beta on May 13, 2026, answers this directly. Include the `cache-diagnosis-2026-04-07` beta header and add the previous message's ID to the request body, as in this fragment:

```json
{
  "model": "claude-opus-4-8",
  "diagnostics": { "previous_message_id": "<ID of the previous message>" }
}
```

The API reports a `cache_miss_reason` that explains where the cached prefix diverged from the prior turn.

*Fix for changed instructions.* If the divergence comes from rewriting your instructions partway through, use a mid-conversation system message. On Claude Opus 4.8, a message with `role: "system"` can follow a user turn inside the `messages` array:

```json
{
  "messages": [
    { "role": "user", "content": "Continue with the next module." },
    { "role": "system", "content": "From now on, answer in bullet points." }
  ]
}
```

Delivering the new instruction this way preserves prompt cache hits in long-running sessions. The feature needs no beta header, unlike cache diagnostics. Placement rules limit where such messages can go, so confirm the position you choose is allowed before you rely on it.